**Checking devices, network and browser ahead of a Zoom meeting or session**

Before a Zoom meeting workflow or session workflow, a developer may want to validate the media devices, the quality of the network and the capability of the browser. A web diagnostics SDK serves this purpose, and its name is the Zoom Probe SDK. That description comes from the probe-sdk skill of the partner-built Zoom plugin for Claude, found in the GitHub repository anthropics/knowledge-work-plugins. The skill's overview points readers to `SKILL.md` as the starting place for full Probe SDK documentation and navigation.